A controller at a manufacturing company built a spreadsheet import for staff spending, and it rejected the value `"12050.5"` because it expected whole cents. Later a busy engineer briefly showed zero spend. Both symptoms match how `period_to_date_spend` works in the Claude API's `SpendSummary` object, which appears as `spend_summary` in the Deny Spend Limit Increase Request response. The field is the member's spend so far in the current period, given as a non-negative decimal string in the minor unit of `currency` (cents for USD). Metered usage is not rounded to whole cents, so the value may carry up to three decimal places, and the import should parse it as a decimal. When the spend reading is temporarily unavailable, the field reads `"0"`, so a zero does not always mean nothing was spent.